**The EFS Terraform error prints a "kept value" with colons in it. How do I read that, and did my failed apply break anything?**

Nothing was changed. In Claude Platform's Enterprise Frontier Safeguards (EFS) S3 setup, `terraform_data.first_external_id` stores the first apply's ids in state and creates nothing in AWS. The apply stops when `organization_id` or `user_profile_id` no longer matches it.

The text after the first colon is the organization id. Anything after a second colon is the user profile ID. If the kept value is right, rerun with those ids, and drop `user_profile_id` when there is no second colon.

Adding `"-replace=terraform_data.first_external_id"` forces new ids, but that renames the roles. Once "Test setup" has passed, Anthropic then loses access to the bucket.